**Q: I'm writing a switch statement over the lease's `state` value for Claude API environment work items. I have queued, starting, active, stopping and stopped. Is that the full set?**

Yes, those five are the complete list. `BetaWorkLeaseState`, the object in the Claude API's beta Environments Work endpoints that describes a work item's lease as the server holds it, has a `state` field giving the current state of the work item. Its value is one of these strings:

- `"queued"`
- `"starting"`
- `"active"`
- `"stopping"`
- `"stopped"`

All five are lowercase, and `"stopping"` and `"stopped"` are distinct values. The `state` field sits alongside `last_heartbeat`, `lease_extended` and `ttl_seconds` in the same object.